An investment relationship was disclosed alongside Anthropic's Sep 28, 2026 announcement of a new runtime option for self-hosted sandboxes in Claude Managed Agents. The runtime, offered in public beta, is NVIDIA OpenShell, and the Claude changelog entry that introduced it closed with a one-sentence statement about the two companies: "NVIDIA is an investor in Anthropic."